Claude apps gateway, Anthropic's self-hosted proxy for Claude Code, lets an organization change model provider without touching developer machines. Any other gateway that exposes a single Anthropic-format endpoint has the same property. The provider sitting behind a Claude Code gateway can be Anthropic's API or a cloud provider, for example Amazon Bedrock, Google Cloud's Agent Platform or Microsoft Foundry.